An open-source contributor suspects that his project's startup checks allow settings together that the code cannot really support. To find such inconsistent combinations, the Claude Security plugin's configuration interaction audit compares two sets of constraints.

Declared constraints are what configuration validation actually rejects, plus documented dependencies and exclusions. Required constraints come from the code. Claude looks for cases such as these:

- A path guarded by one option uses state initialized only under another.
- A feature routes through a subsystem that another option disables.
- Code turned off by one option remains reachable because a different option controls dispatch.

The audit's findings are the gap between the two sets: assignments the code requires excluded that the program accepts with no error, warning, or documented description. The contributor's suspicion becomes a finding only if the combination falls into that gap and the claim is then proven and validated.